A repeated attach request in the Claude Tag API gives back the Bundle target that already exists. This holds when the Bundle, a named set of access for Claude, is attached again in the same place, whether that place is a Slack channel or a Slack workspace. A Bundle target is the object representing one attachment. The Claude Tag API is in beta, and only Claude Enterprise organizations can use it.